When a Python MCP server needs to offer some capability, the deciding question is how complicated the access is. Static or semi-static data that can be reached with simple parameters in a URI template, for example a setting at `config://settings/{key}`, belongs in an MCP resource. An operation that is complex, with validation and business logic, belongs in an MCP tool. This resources-versus-tools rule comes from the Python MCP server guide of the mcp-builder skill in Anthropic's anthropics/skills repository.